Scholar Gateway by Wiley, a connector that brings scientific research into Claude, has datasets covering key STEM subjects. Life Sciences is strongly represented: the collection includes over 300 Life Sciences journals, a significant number of them leading titles, and these journals cover over 900,000 research articles. They form part of the more than 3 million journal articles in Scholar Gateway overall. The connector is in Beta and currently limited to Wiley content.